A vault credential is the stored form of what a Model Context Protocol (MCP) server requires before a Claude Managed Agents agent can authenticate to it. Vaults hold these credentials, and OAuth tokens use the `mcp_oauth` type. On a self-hosted server, that OAuth credential is refused unless the server has an encryption key or a secret manager; the Kubernetes and Docker Compose installs set the encryption key. Refreshing the access token also needs the token endpoint's exact hostname in `mcp.allowed_hostnames`.